Before signing off on a release, a QA engineer wants to compare her team's list of Zoom AI Companion calls against whatever Zoom itself publishes. She needs the original machine-readable definition, not a summary of it.

The rest-api reference `ai-companion.md` in the Zoom plugin, part of Anthropic's knowledge-work-plugins repository, names that original under the heading "Canonical Source." It is an OpenAPI JSON file, a structured description of an API's paths and operations, hosted by Zoom:

```
https://developers.zoom.us/api-hub/ai-companion/methods/endpoints.json
```

The plugin's reference says it mirrors this official Zoom API Hub document and that its endpoint methods and paths were generated from the document's `paths` object. For her check, the engineer fetches that JSON and compares its paths with her team's list.